A team moving to markdown artifacts does not have to declare one system authoritative at the outset. It can cross-reference instead: each markdown file carries the ID of its record in the legacy tracker, and each legacy record stores the commit SHA of its markdown file. The trade-off is that two sources of truth exist side by side. Anthropic's "The AI-native SDLC playbook" names this approach linkage, treating it as the lowest acceptable standard and a sound first step in a transition.